Writing a parser for role permissions, a backend developer needs to know which action values can appear when a permission targets a whole connector, or every connector, instead of one tool. His input comes from the `anthropic_beta_rbac_role_permissions` data source in the Anthropic Terraform provider (public beta), which returns each permission as an `action` on a `resource`.

Grants on `connector` and `all_connectors` resources can carry three kinds of action. One is a tool-access action, `use` or `always_allow`. Another is the scope action, `grant`, which concerns OAuth scopes a role may receive when tokens are minted for a connector. The third is an authentication-method action, `interactive` or `managed`. His parser should accept all five values for these two resource kinds, a wider set than `connector_tool` grants (tool-access actions) or `connector_scope` grants (`grant`) carry.